`oauth.tenantId` belongs to the "Bring your own client" OAuth settings of a `managedMcpServers` entry, which configures a remote MCP server in Claude Desktop on 3P. Single-tenant Entra apps require it. Multi-tenant apps and non-Microsoft identity providers leave it blank. A GCC High or DoD tenant is an exception: `tenantId` stays unset and `oauth.authorizationServer` carries the tenant's address instead.

```json
"oauth": {
  "clientId": "<client-id>",
  "authorizationServer": ["https://login.microsoftonline.us/<tenant-id>/v2.0"]
}
```